**When `session.updated` fires and what it holds**

`session.updated` is emitted in Claude Managed Agents when a session update changed at least one field. Its payload is partial: only the changed fields are included, so a field missing from the event was not changed by that update. Removal of the session's budget is expressed explicitly, with the field present and set to null:

```
budget: null
```

A client therefore treats an absent `budget` field and a `budget: null` field as different things.